# Output token management on the Claude API

Time to last token (TTLT) is how long it takes to receive the entire final response. Claude generates output one token after another, so TTLT falls with every token that goes unwritten, and thinking tokens count alongside the visible reply. When an application uses only a decision and a one-line reason, each added paragraph of explanation is waiting time the user did not need.

## Asking for a shape

The simplest remedy is a prompt that outlines the desired output, ideally with an example. The November 2026 Claude Cookbook latency notebook, whose baseline is Opus 5.5 at medium effort, had one insurance claim decided first in free form and then with the system prompt demanding exactly two lines, a decision and a one-sentence reason. The time dropped from 46.4 seconds to 4.9, and output tokens from 4,913 to 433. Thinking tokens went from 2,083 to 296, so the shorter answer brought shorter reasoning too. Ask for a shape wherever the model writes more than anyone reads.

## Removing commentary

Agents can also be told not to narrate between tool calls. The notebook's system prompt instruction included:

> Write no text outside your tool calls: no plans, notes, summaries or explanations. Nobody reads that text, and the customer waits while you write it.

On its eval, the instruction did not significantly change median (p50) or p90 latency, because Opus 5.5 wrote the same amount with or without it. Accuracy rose 1.2 points, possibly because of a closing sentence about filling in one tool's arguments exactly. The lever is worth testing when nobody reads the text between calls. Check accuracy on each model, since commentary can help a model stay on track in long-horizon tasks.